A workshop instructor, Grace, wants participants to try Claude Code through Amazon Bedrock on their own laptops. Walking the whole room through AWS profiles would use up the first hour, so she is looking for a single secret value to set.

An Amazon Bedrock API key fits. It is a bearer token that authenticates requests in place of AWS credentials, and it works only for Amazon Bedrock. Each participant exports it as `AWS_BEARER_TOKEN_BEDROCK`. In Bash or Zsh:

```bash
export AWS_BEARER_TOKEN_BEDROCK=your-bedrock-api-key
```

In PowerShell:

```powershell
$env:AWS_BEARER_TOKEN_BEDROCK = "your-bedrock-api-key"
```

Once the variable is set, Claude Code authenticates with the key. AWS issues short-term keys, good for up to 12 hours, and long-term keys, which last until a chosen expiration date and which AWS recommends only for exploration.